Ask Aya was being considered for a wider range of features, according to Alistair Stephenson, Chief Strategy and Impact Officer at the National Domestic Workers Alliance (NDWA), which built the AI support tool on Claude. He told Anthropic that NDWA was exploring features that directly benefit care workers in the day-to-day reality of their work, including tools for documenting hours, understanding pay, preparing for hard conversations, contracts, benefits navigation, career growth, and on-the-job decision support.